# Choosing a way to stop automatic plugin updates in Claude Desktop on 3P

In Claude Desktop on third-party (3P) 7.37095.0 or later, Claude Code updates plugins in local Code sessions without asking, if their marketplace has auto-update on. An administrator has four ways to stop this, and each has a cost.

| Setting | Value | Side effect |
| - | - | - |
| `disableAutoUpdates` | `true` | Claude Desktop's own updates stop too |
| `disableNonessentialTelemetry` | `true` | Product analytics and Claude Code's other nonessential requests to Anthropic stop too |
| `userPluginMarketplacesEnabled` | `false` | Marketplaces that the organization didn't provision are hidden, and their plugins no longer load |
| `DISABLE_AUTOUPDATER` | `1` | Claude Code's own updates and plugin updates in a terminal on the device stop too |

The first three are Claude Desktop keys, and any one of them is enough. The last belongs in the `env` block of Claude Code's managed settings.

**You use the Restricted or Locked down profile.** Each already sets at least one of the three keys.

**You use a bootstrap server.** There, `disableNonessentialTelemetry` defaults to `true`.

**You use the Enterprise Admin Console.** Turn on **Block nonessential telemetry** on the **Telemetry & updates** page to set that key.

**You want none of the three keys' effects.** Use `DISABLE_AUTOUPDATER`, with two cautions: a user's `FORCE_AUTOUPDATE_PLUGINS` overrides it, and new managed settings can replace Claude Desktop's policy, the sandbox included.

**You use the console and let developers sign in from Claude Code.** Those managed settings make Claude Code in the terminal and in VS Code disregard your console settings on the device. Pick a Claude Desktop key, or follow the procedure for keeping managed settings beside the console.